Anthropic's article on Skyline, the open source protein analysis software that Brendan MacLean maintains at the MacCoss Lab, draws a comparison between engineers and Claude. Engineers who are knowledgeable enough about a codebase can work across branches and time points. The article states that Claude can do the same, on the condition that it is given sufficient context and direction.